Left over from local testing, the JWT settings of a game-server hosting panel still allow a shared-secret HMAC algorithm next to public-key ones. The panel is about to accept tokens that Anthropic signs for customers' agents.

Those tokens are workload authorization grants from Claude Managed Agents (beta, by request). A decoded grant header looks like this:

```json
{
  "alg": "ES256",
  "typ": "oauth-wag+jwt",
  "kid": "key-..."
}
```

The authorization server uses `kid` to find the customer issuer's key and verifies the signature with it. The grant's `alg` has to equal the `alg` of that key, which is currently `ES256`. An HMAC algorithm or `none` must never be accepted, so the leftover setting has to go. The server also confirms that `typ` is `oauth-wag+jwt` before issuing an access token.